**VS Code commands and settings added in Claude Code 2.1.330**

`/fork` and `/workflows` were added to the Claude Code extension for VS Code in version 2.1.330. `/fork` forks a conversation after its last reply, and `/workflows` opens the agent map with running workflows. Three settings came with them:

- `claudeCode.escapeStopsClaude`: when it is turned off, Escape does not stop Claude.
- `claudeCode.pinPrompt`: lets the user's message scroll away instead of staying pinned.
- `claudeCode.contextUsageThreshold`: sets when the context indicator shows.